# Reference table: adaptive thinking by model family and platform

Find your model family in the left column, then read across to see which versions support adaptive thinking, Claude's per-request choice of whether and how much to reason. The table covers five platforms.

| Family | Claude API | Amazon Bedrock | Amazon Bedrock (bedrock-runtime) | Claude Platform on AWS | Claude Models on Google Cloud (Anthropic managed) |
| --- | --- | --- | --- | --- | --- |
| Fable | 5.2, 5.1, 5 | 5.1, 5 | 5.2, 5.1, 5 | 5.2, 5.1, 5 | 5.2, 5.1, 5 |
| Mythos | 5.2, 5.1, 5, Preview | 5.1, 5 | 5.2, 5.1 | none listed | 5.2, 5.1, 5 |
| Opus | 5.6, 5.5, 5, 4.8, 4.7, 4.6 | 5.5, 5, 4.8, 4.7 | 5.6, 5.5, 5, 4.8, 4.7, 4.6 | 5.6, 5.5, 5, 4.8, 4.7, 4.6 | 5.6, 5.5, 5, 4.8, 4.7, 4.6 |
| Sonnet | 5.6, 5.5, 5, 4.6 | 5.5, 5 | 5.6, 5.5, 5, 4.6 | 5.6, 5.5, 5, 4.6 | 5.6, 5.5, 5, 4.6 |
| Haiku | 5.5 | 5.5 | 5.5 | 5.5 | 5.5 |

All five support the feature through the Messages API. The Claude API, Claude Platform on AWS and the Anthropic-managed Google Cloud offering also support it through Managed Agents, with the same models. Both Bedrock routes list the Messages API alone.

Mythos is the family that varies most. Claude Mythos Preview appears only under the Claude API. Claude Mythos 5 is on Amazon Bedrock but not on bedrock-runtime, and Claude Mythos 5.2 is the reverse.

Amazon Bedrock has the shortest list. It leaves out Claude Fable 5.2, Claude Opus 5.6 and 4.6, and Claude Sonnet 5.6 and 4.6, all of which the other four include.